`ContentBlockParam` is one of the content block parameter types in the Claude API Java SDK, next to `TextBlockParam`, `ToolUseBlockParam` and `ToolResultBlockParam`. These four are non-beta types. Their package is `com.anthropic.models.messages`, which is the one that `client.messages()` works with, as opposed to the beta package used by `client.beta().messages()`.

```java
import com.anthropic.models.messages.ContentBlockParam;
import com.anthropic.models.messages.TextBlockParam;
import com.anthropic.models.messages.ToolUseBlockParam;
import com.anthropic.models.messages.ToolResultBlockParam;
```